**Q: Does the flow chart for unanticipated problem reporting have to go in the protocol itself? I assumed the NIH/FDA template in Anthropic's clinical-trial-protocol skill wanted it all there.**

No. The protocol describes the reporting procedures and timeframes, but the template says further details should be included in a MOP or SOP (manual of procedures or standard operating procedure). That document holds the description and flow chart of when events are reported to regulatory groups and to oversight groups, such as a DSMB (data and safety monitoring board), a safety monitoring committee, or an independent safety monitor. It should also identify which study staff are responsible for completing and signing off on the unanticipated problem (UP) report forms.